Printing the text that Claude returned for a batched request takes a few steps in the Anthropic C# SDK. The text sits in the `Text` property of `TextBlock` objects, which are picked out of the message content with LINQ, so the file needs `using System.Linq;`. The message itself is reached by first confirming that the Message Batches API result was a success, using `item.Result.TryPickSucceeded(out var ok)`.

```csharp
await foreach (var item in client.Messages.Batches.ResultsStreaming(batch.ID))
{
    if (item.Result.TryPickSucceeded(out var ok))
    {
        foreach (var text in ok.Message.Content.Select(b => b.Value).OfType<TextBlock>())
        {
            Console.WriteLine(text.Text);
        }
    }
}
```